**First time building a relay in front of the Claude API. I rebuild the headers and JSON body from scratch for each call. What do I have to be careful not to alter?**

Two things should reach the API exactly as your caller sent them: the `anthropic-beta` header and the `thinking.block_binding` field. They matter on models with preserved thinking, such as Claude Opus 5.5, where a change to earlier history can invalidate thinking, fail the prefix check, and bring a 400 error. Callers need that field, together with the `thinking-binding-controls-2026-08-01` beta in the header, to choose `"drop_block"`. Copy both across untouched. Handling them separately is risky, because a request that keeps the setting but loses the beta header gets a 400 error.